Server-side storage is a requirement of the Message Batches API, Claude Platform's asynchronous way of handling many Messages requests together. Both inputs and outputs are stored until the batch completes and its results are retrieved. The reason lies in the workflow: a developer submits the batch, polls its status, and fetches results only after processing has ended for all requests. Stored batch data is kept for up to 29 days after batch creation.